**Regex in `group`? I want `squad-a` through `squad-z` matched by one rule on self-hosted Claude Managed Agents.**

Use the wildcard syntax instead. In the `roles` list of an `auth.issuers` entry, a `group` is either an exact name or a pattern, where `?` stands for one character and `*` for any run of characters.

```yaml
# inside one auth.issuers entry
roles:
  - group: "squad-?"
    role: developer
  - group: "ops-*"
    role: admin
```

Here `squad-?` matches `squad-a` but not `squad-ab`. Someone who belongs to both `squad-a` and `ops-oncall` matches two pairs, and the highest matching role wins. A caller whose groups match nothing gets `default_role` if the entry sets it. Set that field only if everyone able to get a token for the audience should have access.